**`permission_policy` options for web search, write and defaults**

`permission_policy` is the permission policy for tool execution in the `anthropic_beta_agent` data source, which belongs to the Anthropic Terraform provider (public beta) and retrieves a Managed Agents agent. Under `tools.agent_toolset_20260401`, the block has an identical shape in `configs.web_search`, `configs.write` and `default_config`. In each of those places it holds three read-only nested options of type Attributes: `always_allow`, `always_ask` and `auto`.

```
permission_policy
  always_allow  (Attributes)
  always_ask    (Attributes)
  auto          (Attributes)
```